Token usage in Claude Opus 4.8 coding agents can depend on how many user turns the agent takes. An autonomous, asynchronous agent receives a single user turn. An interactive, synchronous agent receives several. The model tends to use more tokens in the interactive setting, and the primary cause is that Claude Opus 4.8 reasons more after user turns.